**Q: In Claude Code I added a plugin marketplace as `<owner>/<repo>`. So for `/plugin install` I just put that same repo path after the `@`, correct?**

Not quite, because the two commands take different identifiers. `/plugin marketplace add` takes the repository, written as `<owner>/<repo>`. The install command takes the marketplace's name:

```
/plugin marketplace add <owner>/<repo>
/plugin install <plugin>@<marketplace-name>
```

That name comes from the `name` field in the marketplace's `marketplace.json`, the file that defines its catalog of plugins, usually found at `.claude-plugin/marketplace.json` in the root of the repository. Use the value of that field after `@`. You can read it in the file, and Claude Code also prints it once the marketplace has been added. If the marketplace is third-party, remember that Anthropic doesn't review it.